A member of a Claude organization may ask Anthropic to review a usage policy warning, and the Compliance API activity feed records that the request was sent. The request has a tagged ID that looks like "wapl_01HX...", stored in the `warning_appeal_id` field. To find these events in the output of GET `/v1/compliance/activities`, match the activity type `org_warning_appeal_submitted`.